**We're drafting the prompt for a Claude agent that will work on one codebase over many sessions. What working habits should it ask for?**

Ask for three, and state each explicitly. Tell Claude to keep track of its own progress. Tell it to focus on incremental work. And tell it to complete components efficiently before moving on to the next one.

These requests fit how Claude's latest models handle long-horizon tasks: they stay oriented across extended sessions by making steady advances on a few things at a time instead of attempting everything at once. For example, if the job covers authentication, user management, and API endpoints, the prompt would have Claude finish one of those components and record its progress before starting another.